After switching internet providers, a veterinary scheduling startup needs to update the set of network addresses permitted for its Claude Console organization. Its lone infrastructure engineer also wants the same script to be able to toggle the Compliance API.

The Admin API has a request for each job:

```
POST https://api.anthropic.com/v1/organizations/ip_allowlist
POST https://api.anthropic.com/v1/organizations/compliance_settings
```

The first replaces the IP allowlist. The second turns the Compliance API on or off. Both affect how the organization is protected or monitored, which puts them among the sensitive actions, the requests that by default need an access token with the `org:admin` scope. An API key sent to either one draws a 403 with `api_key_sensitive_actions_disabled` unless an admin has made the exception for API keys. The engineer should use a token, whose short life limits the harm if it leaks.